**Is there one "Anthropic role" ARN to grab after running the EFS bucket Terraform? I was going to copy the published file and apply it for my customer.**

There are seven roles, and the published file isn't the one to apply. The published copy of the Amazon S3 Terraform file for a customer-held bucket under Claude Platform's Enterprise Frontier Safeguards (EFS) exists for review only. Your customer runs only the file from the **Connect storage** dialog box.

An apply creates seven IAM roles and returns a separate ARN output for each: `IngestRoleArn`, `ReadRoleArn`, `MaintenanceRoleArn`, `MediaErasureRoleArn`, `VerifyRoleArn`, `TranscriptsRoleArn` and `ReviewRoleArn`. One label differs slightly from its role key: the `verify` role's output is described as "The verifier role."

```hcl
output "VerifyRoleArn" {
  description = "The verifier role."
  value       = aws_iam_role.anthropic["verify"].arn
}
```